**Q: Which flags can I pass to `claude agents` to configure the background sessions it dispatches?**

A: Claude Code 2.1.142 added eight flags to `claude agents`, the command that opens agent view, Claude Code's list of sessions:

- `--add-dir`
- `--settings`
- `--mcp-config`
- `--plugin-dir`
- `--permission-mode`
- `--model`
- `--effort`
- `--dangerously-skip-permissions`

All eight configure the background sessions that get dispatched. Between them they cover added directories, settings, MCP configuration, the plugin directory, permission behavior, the model, and the effort level.